**Troubleshooting the Claude Gateway Terraform (Cloud Run) example**

These symptoms apply to the Terraform example under `examples/gateway/gcp/terraform/` in anthropics/claude-code.

**A precondition on `gateway.yaml` fails.** Terraform reads `../gateway.yaml` and enforces that no `REPLACE_ME` remains. Create the file with `cp ../gateway.yaml.example ../gateway.yaml` and fill in each one. The copy is gitignored, and only the template is committed.

**The Cloud Run deploy fails over the OIDC secret.** The service mounts `latest` of the secret that Terraform creates from `oidc_client_secret`, and the deploy fails when no version exists. The variable is required in `terraform.tfvars`, alongside `project_id`, `region` and `image_tag`, which is set after the image is pushed.

**The organization rejects `allUsers`.** `allow_unauthenticated = true` grants `allUsers` `run.invoker`, which is fine on a normal org and rejected under Domain Restricted Sharing. Set it `false` there; a load balancer does not bypass the IAM check. The gateway runs its own OIDC, so the invoker check must still be opened or disabled. The preferred `invoker_iam_disabled = true` needs no `allUsers` binding and works under Domain Restricted Sharing. When org policy blocks both, use the GKE track.

**`terraform destroy` refuses.** `deletion_protection` defaults to `true` on Cloud SQL and Cloud Run, and the provider reads it from state rather than config. Set it `false`, run `terraform apply`, then destroy.

**Destroy stops at the VPC network.** The Private Services Access peering, shared by every private-IP service on the VPC, has `deletion_policy = ABANDON`. After the Cloud SQL instance is gone, run:

```bash
gcloud services vpc-peerings delete --service=servicenetworking.googleapis.com \
  --network=cc-gateway-vpc --project=<project>
terraform destroy
```